`doc-flow`, `doc-tree` and `doc-draft` are three additional blocks in the runtime of the html-plan plugin, found in the GitHub repository anthropics/claude-plugins-community. They show connected parts, the files that exist, and long text for the reader to edit, respectively. The skill's blocks reference lists them after the main blocks, such as `doc-mock`, `doc-calls`, `doc-schema`, `doc-code` and `doc-ask`, and limits their use with one instruction: "Reach for these only when nothing above fits."